The "Claude for Legal teams" webinar, offered on demand by Anthropic, goes beyond showing Claude Cowork at work on documents. Anthropic says it also gives practical answers on security and data privacy, along with the rollout questions that a legal organization's IT team and general counsel (GC) are going to raise about Cowork.